A spreadsheet add-in wants snappy answers for simple formulas and deeper reasoning for tangled financial models. Its developer asks whether tuning these trade-offs alters how requests are retained.

Four Claude Messages API features are relevant: thinking (`thinking`), adaptive thinking, effort (`effort`) and fast mode (`speed: "fast"`). All four are eligible for zero data retention (ZDR, in its Legacy and beta EFS forms) and for HIPAA readiness. Fast mode uses the same `/v1/messages` endpoint with faster inference, and ZDR applies whatever the speed setting.

Two limits remain. Thinking titles (`display: "titles"`) are excluded: they are ZDR eligible but not HIPAA eligible. And Covered Models, which otherwise require 30-day retention, fall under Legacy ZDR only if the organization qualifies to use that model under it.